**Solo developer here, so customer questions land in my inbox. My app uses Linked billing with Claude Platform OAuth. What should I get familiar with so I can answer people properly?**

Learn the three things that your customers see for themselves:

1. The approval page
2. The spend caps
3. The emails

Knowing what each of these shows puts you in a position to support the people who use your Linked billing app.

Check your knowledge again from time to time, because Claude Platform OAuth is a Beta Service. It is prerelease software whose endpoints, parameters, and behavior can change during the beta, and it might not be suitable for production use.